A fact-checker sees the claim that a company topped expectations and raised its outlook, and he asks: whose expectations, as of when, and raised from what? The citations checklist of the earnings-analysis skill, in the best-practices guide of the earnings-reviewer plugin in Anthropic's anthropics/financial-services repository, specifies the evidence for each part.

Beat/miss analysis cites a source for consensus, the market's expected figures, such as Bloomberg or FactSet. That citation includes an "as of" date at the pre-earnings close. The company's reported results are cited to the earnings release or the 10-Q, the quarterly filing.

Guidance, the company's outlook, needs two citations. Current guidance is cited to the earnings call transcript or release, and prior guidance to the previous quarter's materials. Both of those guidance sources must be hyperlinked.